**Reading a mixed-format folder on your own computer**

An audit folder can contain several formats: a policy may be a Word doc, a contract a PDF, a log a spreadsheet, and another record a scan. All of these can be read by Claude when it is pointed at the folder that holds them. The product that offers this direct work with local files is Claude Desktop, where Claude can read everything inside the chosen folder.